**Which page to connect a service from in Claude Tag**

How far a new credential reaches in Claude Tag depends on the page where an admin connects it. Connect it from the **Slack** page, the scope covering all connected workspaces and channels, and it applies everywhere. Connect it from the page of one workspace or one channel, and it gets added just to that place. In both cases the route is **Add** under **Claude's access**, then **Connector**. That opens the dialog's **Connectors** tab, where **Connect new** lists the connectable services beneath the connectors already found on the **Claude's connectors** tab.